A prompt writer at a small agency needs his agent to pause until a deployment finishes, and he is looking for wording that another team actually shipped, both for the opening instruction and for later ones.

The archived riv2025-long-horizon-coding-agent-demo from Anthropic holds both messages in `claude_code.py`. Commit `3744400` changed the initial message to say "WAIT for CI/CD deployment" and "Do NOT proceed until status=succeeded". The status comes from SSM deploy-state, the record that the agent polls for the deployment result. The continuation message was simplified to check deploy-state and to wire `VITE_API_URL`, the frontend's API address, if it is missing. These edits followed the runs for issues #17 and #22, in which, by the project's CLAUDE.md, the agent never polled deploy-state and the frontend fell back to localStorage.